**We redeploy our listener a few times a day. I assumed that reopening the Claude Managed Agents event stream starts from the beginning of the session. True?**

No. Each new connection to a session's event stream delivers only events emitted after it opened, so whatever happened during the redeploy never shows up on it. That includes the events of workflow runs, the background executions of multi-agent programs that the agent writes.

Fill the gap by listing the session's past events with a `types` filter, giving one entry for each event type you want, such as `workflow_run.created` and `workflow_run.status_ended`. The filter's spelling varies: `types[]` in curl, `--type` in the CLI, and `Types` in C# and Go. Page through the results to the end. Claude Managed Agents is in beta and uses the `managed-agents-2026-04-01` header.